**Q: Does the ip-legal matter-workspace skill ever look at other clients' matters while I'm working in one?**

Only if a setting allows it. The matter-workspace skill, in the ip-legal plugin of Anthropic's claude-for-legal repository, says that it never reads across matters unless `Cross-matter context` is set to `on` in the practice-level CLAUDE.md. That file is the practice profile, stored in `~/.claude/plugins/config/claude-for-legal/ip-legal/`. The rule fits the purpose of a matter workspace, which is to keep one client's or engagement's context separate from every other. Unless that setting is `on`, the skill's stated rule is that context stays within its own matter.